Everything at Kwame's company runs in containers, and he'd like to avoid maintaining one lone virtual machine just for the proxy in front of Claude's coding sessions.

The self-hosted Agent Proxy for Claude Code, which is in public beta, can run on a Linux VM or in a Kubernetes pod. The pod is suitable only if two conditions hold before any key goes into a Secret:

1. Nothing else reads the proxy's secrets.
2. Nothing else changes the proxy.

Both conditions exempt the cluster's own controllers and administrators. The order matters, so Kwame verifies first and stores keys afterward. His cluster is shared by many teams, and he can't confirm who can read Secrets across it. In that case the right choice is the VM, and the Agent Proxy key shouldn't be placed in that cluster.